**Getting a session's skills onto a self-hosted machine in TypeScript**

If you drive the beta poller and session tool runner of the Anthropic TypeScript SDK yourself, your code handles downloading each managed-agents session's skills. They land in `{workdir}/skills/<name>/`, so a `workdir` of `/workspace` gives `/workspace/skills/<name>/`. Afterwards, a cleanup function should be awaited in `finally`, once the session tool runner loop has ended. Both the download and that cleanup function come from `setupSkills`, which takes an `AgentToolContext` and is available on Node only.

```ts
import { setupSkills, type AgentToolContext } from '@anthropic-ai/sdk/tools/agent-toolset/node';

const ctx: AgentToolContext = { workdir: '/workspace', client, sessionId: work.data.id };
const cleanupSkills = await setupSkills(ctx);
try {
  // iterate the session tool runner here
} finally {
  await cleanupSkills();
}
```